**PowerPoint XML Reference (pitch-deck skill, Pitch Agent plugin)**

The PowerPoint XML Reference is a file in the pitch-deck skill of the Pitch Agent plugin, published in the GitHub repository anthropics/financial-services. It collects OOXML patterns for arrows, chevrons, text boxes, filled shapes, images and connector lines. The file presents these patterns as material for reference and for targeted modification of elements that already exist. Creating shapes, text boxes and images is left to python-pptx wherever that library has an API. Colors in the examples, such as `E67E22` and `D35400`, are placeholders, and the template's brand colors should replace them.